**Q: Am I right that the code execution output block and its param version look the same in Claude's beta Messages API?**

Yes, their fields match. `BetaCodeExecutionOutputBlock` and `BetaCodeExecutionOutputBlockParam` each consist of a `type` set to `"code_execution_output"` and a `file_id` string. One small difference in their definitions is that the non-param block also lists `code_execution_output` as the default for `type`. With a placeholder standing in for the file identifier, either one has this shape:

```json
{
  "type": "code_execution_output",
  "file_id": "<file id>"
}
```

The similarly named `BetaBashCodeExecutionOutputBlock` is a separate type. It also has a `file_id` string, but its `type` value is `"bash_code_execution_output"`.